**Q: We configured allowed users and a verified-domain restriction in Claude in Slack. Do I redo those for Claude Tag, and does the Slack app itself need touching?**

Both settings carry over: your allowed users and your verified-domain restriction stay in place under Claude Tag. Normally the Slack app needs no action either.

The exception is an earlier install that predates a permission Claude now uses. In that case, the reply to `@Claude connect` says so when you pair the workspace. A Slack admin then clicks the install link in that reply and approves the consent screen. This installs over the existing app, so you keep the same Slack app and the same `@Claude` handle.